**Finding a community legal skill before installing it**

A user of Anthropic's claude-for-legal plugins who wants to find a community-written legal skill, compare descriptions and read a candidate's complete `SKILL.md` definition file ahead of installation has a dedicated command for the job. The search covers the watched registries, the skill collections on the user's watchlist. The command is `/legal-builder-hub:registry-browser`, optionally followed by a search query, and it runs the `registry-browser` skill of the Legal Builder Hub plugin in the anthropics/claude-for-legal repository.